**Q: What does `prefix_diff.py` actually verify around a compaction boundary?**

`prefix_diff.py` compares captured Claude API requests to find changes that affect preserved thinking. With on-demand compaction (beta `compact-2026-09-04`) the front of the history is replaced by a `compaction` block, so the script lines a request up with the earlier one using a kept thinking block that both carry.

When the compaction request is itself in the capture, three more checks run:

- Its `system` and `tools` against the conversation's.
- The adopting request's `system` and `tools` against the compaction request's. The adopting request is the first to send the block.
- Whether the dropped range equals the messages that the compaction request carried.

Kept turns are checked only when the block is its own `assistant` message.